Skill and plugin scanning, Claude's malicious-content check for third-party skills and plugins, is on by default for Enterprise organizations that hadn't chosen a setting before October 2, 2026. Where it is off, an Owner or Primary Owner can enable it:

1. Open Organization settings > Plugins & skills (claude.ai/admin-settings/skills) and select the "Policy" tab.
2. Turn on **Skill and plugin security scanning**.

After that, every new skill and plugin upload or edit in the organization is scanned automatically, at no extra cost.